**Why recognizing a name is not enough to skip the lookup**

Recognizing a product's name differs from knowing its current state. A model with some background can write an answer that sounds authoritative while being out of date, and the partial knowledge is what lends it that tone. This matters for Claude Fable 5.1 at `low` effort, where answers from memory are more likely than on Claude Fable 5. The argument that familiarity doesn't excuse the model from searching is written into Anthropic's search-verification prompt, which belongs in the system prompt.